Hana teaches piano and runs a small music school. Her invoices are recorded in her accounting ledger and also show up in the payment processor that families use, and she worries that one family might be chased twice for the same term's fees.

Anthropic's Small Business plugin handles this in its invoice-chase skill. The skill tells Claude to pull from every connected accounts-receivable source, meaning each system that lists money owed, and then to deduplicate, because the same invoice can appear in both the ledger and the processor. Duplicates are found by matching on customer plus amount plus date. When two records match, the skill prefers the ledger's version, since that is what the owner's books say. For Hana, a fee listed in both places becomes one entry, carrying the details from her ledger.